For three weeks, one agent conversation has been cataloging a seed bank's inventory, and it's nearly done. An unrelated problem is forcing the team back to the much older version it ran before upgrading.

The session runs Claude Haiku 4.5 on self-hosted Claude Managed Agents 0.20.0, and the target release is 0.16.x. On 0.16.x or earlier, a Claude Haiku 4.5 session with more than 200,000 tokens of history ends permanently at its next turn. The cataloging session is past that size, so the first message sent to it after the rollback would end it for good.

Finish any task needed from long Claude Haiku 4.5 sessions before returning to 0.16.x or earlier, while 0.20.0 is still running. Here, the agent completes the catalog first, and the redeploy follows.